Going through the answers to a Claude Message Batches API job in Java follows a stream pattern: open the stream with try-with-resources, call `stream()`, and handle each item in `forEach`. The items are `MessageBatchIndividualResponse` objects from `com.anthropic.models.messages.batches`, wrapped in `com.anthropic.core.http.StreamResponse`. The Anthropic Java SDK method that opens the stream takes the batch ID and is named `resultsStreaming`.

```java
try (StreamResponse<MessageBatchIndividualResponse> results =
        client.messages().batches().resultsStreaming(batch.id())) {
    results.stream().forEach(response ->
        response.result().succeeded().ifPresent(ok ->
            System.out.println(response.customId() + " succeeded")));
}
```